About 26 MB is the saving expected when an Android app using the Zoom SDK sets `abiFilters 'arm64-v8a'` in Gradle so that it includes only that CPU architecture. An APK with both `arm64-v8a` and `armeabi-v7a` measures roughly 97 MB, compared with roughly 71 MB for `arm64-v8a` alone. A build limited to `armeabi-v7a` is around 47 MB, and one without any Zoom SDK is around 11 MB. The APK sizes come from the Zoom Developer Forum, as cited in the SDK Size Optimization guide of the Zoom plugin in Anthropic's `knowledge-work-plugins` repository.